Sending a fixed thinking budget to Claude Haiku 5.5 through the Messages API returns a 400 error. A setting like this one, written for Claude Haiku 4.5, is the cause:

```json
{ "thinking": { "type": "enabled", "budget_tokens": 8000 } }
```

The replacement is adaptive thinking, which has no budget field:

```json
{ "thinking": { "type": "adaptive" } }
```

Parsers that assume the answer sits in position one of the response content also need an update for Claude Haiku 5.5, so that they select each content block by `type`.